**My environment was created fine, but starting a session returns a 400 ever since I gave one of my helper agents an MCP server. The main agent has none. What am I missing?**

Check the network settings. In Claude Managed Agents (beta), a cloud environment with `limited` networking has a flag, `allow_mcp_servers`, that opens access to the agent's configured MCP server endpoints. It defaults to `false`. While it stays `false`, session creation fails with a 400 error when the agent declares an MCP server whose host is missing from `allowed_hosts`, the list of reachable hosts. That check also covers any agent it can delegate to, which fits your helper.

Either of two fixes works: add the MCP server's host to `allowed_hosts`, or set `allow_mcp_servers` to `true`.